Three weeks into opening an office abroad, a paralegal at a furniture manufacturer has lost track of where the project stands. Some tasks were finished, others were waiting on those tasks, and she suspects that a few dates have slipped. Her manager wants to know what comes next.

The expansion-update skill in the Employment Legal plugin for Claude updates the status of an international expansion project that is already in progress. It does three things: it recalculates what is now unblocked, flags anything overdue, and surfaces the next priorities. It differs from the plugin's expansion-kickoff skill, which begins planning for a new country. Because her project is under way and work has moved on, the paralegal uses expansion-update. The unblocked items, overdue flags and priorities give her an answer for her manager.